**Making Claude Code react to what happens in a session**

Priya, a backend developer, keeps a wish list for Claude Code: notice each time a tool runs, adjust certain prompts before they are sent, and change how one part of the screen looks. She assumes that these wishes need three different kinds of extension.

One mod can cover all three. A Claude Code mod is a plugin that changes how Claude Code looks and behaves. Its code is a set of event handlers written in JavaScript or TypeScript. When an event happens, such as a tool call, a submitted prompt, or a part of the interface being drawn, Claude Code calls the handler for it. The handler then has three choices: watch the event, change it, or take it over. Priya can describe what she wants in a Claude Code session and have Claude write the mod.